Marisol runs a three-person web shop and spends the last week of December listing anything in her toolchain that might change over the holidays. Her developers use Claude Code every day, signed in through Anthropic's own apps, and one of them relies on the feature that lets a second model weigh in on a task.

That feature belongs on her list. In a Claude changelog entry dated December 21, 2026 and labeled "Deprecated", Anthropic announced that the experimental advisor feature in Claude Code would turn off starting January 5, 2027. The change applies when Claude Code is used through Anthropic's own API and apps, with one exception: Claude Enterprise in AWS Marketplace. Marisol's team works through Anthropic's apps and is not on Claude Enterprise in AWS Marketplace, so she marks January 5, 2027 as the date the advisor turns off for them.